**Q: Computer use sounds like the more powerful option, so shouldn't I pick it over the browser tool even for web-only jobs?**

For a job that never leaves webpages, the browser use tool is the closer match. Its member tools, the individual actions it gives Claude, read and act on the page itself, and it needs no full desktop environment. The computer use tool (`computer_toolset_20260801`) works differently: it gives Claude screenshots plus mouse and keyboard control of a desktop environment that your application runs. So ask where the task takes place. Comparing listings across a few sites stays inside webpages and suits the browser use tool, while operating a desktop is what the computer use tool provides.